Viktor's terminal multiplexer already claims `Ctrl+S` and `Ctrl+T`. He remapped shortcuts in Claude Code's `keybindings.json`, but the screen listing his background tasks pays no attention to the file.

That screen is agent view, a research preview opened with `claude agents`. Before Claude Code v2.1.257 it ignored `keybindings.json`, and `Ctrl+S`, `Ctrl+T`, and `Ctrl+G` were fixed. Version 2.1.257 made those three keys follow the file, each through a named context and action:

- `Ctrl+S` goes through `agents:switchView` in the `Agents` context.
- `Ctrl+T` goes through `agents:togglePin` in the `Agents` context.
- `Ctrl+G` goes through the `chat:externalEditor` binding in the `Chat` context.

On v2.1.257 or later, Viktor rebinds the two `Agents` actions to keys his multiplexer leaves free. If he also wants to move `Ctrl+G`, he changes it under `Chat`, not `Agents`.